The legal team at a company has just published a revised AI acceptable use policy. The associate who maintains their Claude setup asks whether the AI Governance plugin's record of the old policy needs attention.

It does. In Anthropic's `ai-governance-legal` plugin, from the claude-for-legal repository, the practice profile has a section called "AI policy commitments" that the cold-start-interview skill extracts from the company's policy, noting the policy's name or URL and the date. It lists prohibited uses, required safeguards, disclosure obligations toward customers, employees or affected parties, approved vendors or tools, and prohibited vendors or tools. The last two can instead say "maintained in allowlist" or "maintained in blocklist".

The template's own note says that if the policy changes, the user should re-run setup or edit that section. The associate can edit the file by hand or run `/ai-governance-legal:cold-start-interview --redo`.